Dev, who maintains an open-source charting library, wonders why his CLAUDE.md instructions don't make every turn in Claude Code expensive, given that they are part of every request.

The answer lies in how Claude Code arranges a request for prompt caching. The API reuses earlier work by exactly matching the start of a request, the prefix, against recently processed content. To get the most from that, Claude Code places content that rarely changes first:

1. System prompt: core instructions and tool definitions.
2. Project context: CLAUDE.md, auto memory and unscoped rules.
3. Conversation: the user's messages, Claude's responses and tool results.

Dev's CLAUDE.md is in the second layer, ahead of the conversation that grows each turn. New messages land behind it, so on a normal turn it is re-read from the cache at the cached token rate. Claude Code does this ordering itself.